**"Move chats into projects" is a Claude feature for team or organization accounts, right?**

Not according to its listing. Anthropic's Claude changelog tags the "Move chats into projects" entry with the account type Individual. The same entry, dated Dec 14, 2026, gives the product as Claude and the feature as Projects, so the capability is an addition to Projects in Claude. It was announced as a beta on Pro, Max, and Ultra plans, and it lets users move their own chats into their private projects. Individual is the only account type that the changelog entry names.